**Q: `high` to `medium` effort on a long-running Claude coding agent: how much cheaper, how risky?**

On long coding tasks in Anthropic's tests, `medium` came in about 30% to 52% below `high` on cost, and `low` was about two thirds cheaper than `high`. Lower effort is faster as well. The risk is harder to state as one number because it varies with the task and the model. Scores dropped by as much as 34 points, while one research agent lost just 3.3 points. With a range that wide, baseline your own tasks at each effort level and plot score against spend before changing the production setting.